**Q: Won't the auto-reconnect in the Zoom plugin's sample client fire on every close, even when I call `disconnect()` myself?**

It won't. The example `ZoomWebSocketClient` from the partner-built Zoom plugin in Anthropic's knowledge-work-plugins repository reconnects automatically only when the close code is something other than 1000 (normal closure). Both `disconnect()` and `refreshToken()` close the socket with `close(1000)`, so these deliberate closes skip the automatic reconnect.

```javascript
this.ws.on('close', (code, reason) => {
  console.log(`Disconnected: ${code}`);
  this.stopPing();
  if (code !== 1000) {
    this.reconnect();
  }
});
```

For other codes, `reconnect()` uses exponential backoff, meaning the wait doubles with each attempt:

```javascript
const delay = Math.min(1000 * Math.pow(2, this.reconnectAttempts), 30000);
```

The first wait is 1 second, and the delay is capped at 30 seconds.